**Design note: a per-thread table for a Managed Agents session**

We want one table row for each thread in a session. The data comes from List Session Threads (`GET /v1/sessions/{session_id}/threads`), a beta endpoint of Claude Managed Agents on the Claude API. The field names below are those in its example response.

**Agent columns.** Each thread embeds an `agent` object (`type: "agent"`, id prefix `agent_`). The row shows `name`, `version` and `model.id`, such as `claude-opus-5-5`. An expanded view adds `description`, `system`, `execution_identity` (for instance `{"type": "service_account"}`), `mcp_servers`, `skills`, and the remaining model settings `effort`, `inference_geo` and `speed`.

**Tool column.** The agent's `tools` array holds an entry of type `agent_toolset_20260401`. We display its `default_config`, which in the example is `{"enabled": true, "permission_policy": {"type": "always_ask"}}`, and list the `configs` array next to it.

**Timing columns.** These come from `stats`: `startup_seconds`, `active_seconds` and `duration_seconds`. The name `active_seconds` occurs in `usage` too, so the column labels must state which object they read.

**Consumption columns.** These map to `usage` as follows.

| Column | Field |
|---|---|
| Input and output | `input_tokens`, `output_tokens` |
| Cache reads | `cache_read_input_tokens` |
| Cache creation | `cache_creation.ephemeral_5m_input_tokens`, `cache_creation.ephemeral_1h_input_tokens` |
| Server tools | `server_tool_use.web_search_requests`, `server_tool_use.web_fetch_requests` |
| Cost | `list_cost.amount`, `list_cost.currency` |

The `amount` arrives as a string, and we store it together with its `currency`, for example `USD`.